**`client.beta.vaults` in the Python, TypeScript and Go SDKs**

`client.beta.vaults` is the namespace that manages Claude Managed Agents (beta) vaults, the stores of Anthropic-managed credentials, in the Python and TypeScript SDKs. Its method names are identical in both languages, and `client.beta.vaults.credentials` repeats them for the individual secrets inside a vault. The Go SDK handles vaults under `client.Beta.Vaults` with capitalized names.

```
Python / TypeScript
client.beta.vaults.create / retrieve / update / list / delete / archive
client.beta.vaults.credentials.create / retrieve / update / list / delete / archive

Go
client.Beta.Vaults.New / Get / Update / List / Delete / Archive
```